# Code review: a mirror login file for Claude Science

A lab member drafted a file so that Claude Science could install from a package mirror that requires a login. The draft was saved as `.netrc` in the home folder of a laptop that runs the Claude desktop app, and the plan was to share it with the whole lab:

```
machine MIRROR_HOST login USERNAME password TOKEN
```

**The line's shape is right.** Replace `MIRROR_HOST`, `USERNAME`, and `TOKEN` with real values.

**The location is wrong for the laptop.** For the Claude Science virtual machine on your own computer, the line belongs in `.claude-science/conda/.netrc` inside your home folder. Create that file if it doesn't exist, and make it readable only by you.

**Drop the plan to share it.** Each person adds their own mirror login. Anyone who prefers not to edit a file can open **Science** in the desktop app sidebar (**Settings > Capabilities** if **Science** isn't shown), select **Add** next to **Your login** under **Package mirror**, and save a username with a password or token.

**The cluster needs separate handling.** Plain `.netrc` in your home folder is the correct place for the login on a connected server, lab machine, or cluster. Claude installs there from whichever HTTPS mirror that machine names in `PIP_INDEX_URL`, `pip.conf`, or `.condarc`.

**For remote control connections, read the terminal.** When you connect, it names the mirror and shows where to save your login. Such a machine can use the mirror an Owner saved if it lacks its own. Packages may still arrive from public sites, for instance if the machine's own mirror is unreachable when Claude Science starts.